**`status` and `is_error` on a `tool_result` block (Claude Messages API)**

The `status` field, part of async tools on the Claude Messages API, reports a call's state as `running`, `completed` or `failed`. It is mutually exclusive with `is_error`: one block can't carry both fields, whatever their values, and `is_error: false` counts as carrying it. A `failed` status means the same as `is_error: true` and shares its rule that `content` must be text and can't be empty.

```json
{ "type": "tool_result", "tool_use_id": "toolu_01", "status": "failed", "content": "The build stopped with an error." }
```